**`rbac_groups.set` and `rbac_groups.retrieve` (Anthropic Python SDK, beta)**

`rbac_groups.set(rbac_group_id, **params)` writes the Claude Code managed settings of one RBAC (role-based access control) group through POST /v1/organizations/claude_code/managed_settings/rbac_groups/{rbac_group_id}. The method is called `set`, not `create` or `update`. Its reading counterpart, `rbac_groups.retrieve(rbac_group_id)`, uses GET on the same path. Both belong to `client.beta.organization.claude_code.managed_settings` and return `BetaClaudeCodeRBACGroupManagedSettings`.

```python
client.beta.organization.claude_code.managed_settings.rbac_groups.set(
    rbac_group_id, **params
)
client.beta.organization.claude_code.managed_settings.rbac_groups.retrieve(rbac_group_id)
```